# Welcome memo for platform administrators on Google Cloud

You're joining a team that runs the Anthropic Terraform provider against Claude Models on Google Cloud (Anthropic managed). These points tend to surprise people who learned the provider on the Claude API.

**Our provider block has no `organization_id`.** The Claude API requires that argument, but this platform takes `workspace_id` in its place, as Claude Platform on AWS does. The value names the workspace that the provider acts in. Make sure that workspace already exists when you run `terraform plan`.

**Access questions go to IAM.** What our cloud credentials can reach is set by Google Cloud's IAM, not by `workspace_id`.

**The administrative types you can use** are these:

- Workspaces: `anthropic_workspace` and `anthropic_beta_workspace`
- External keys: `anthropic_external_key`
- Telemetry: `anthropic_telemetry_destination` and `anthropic_beta_telemetry_destination`
- Compliance: `anthropic_compliance_settings`
- Data sources: `anthropic_models`, `anthropic_rate_limits` and `anthropic_workspace_rate_limits`

Types with `beta_` in the name call a beta API. If you share snippets with colleagues on Claude Platform on AWS, everything above carries over except the two rate limit data sources, which are listed for Google Cloud and not for AWS.

**Workspaces start out protected.** `anthropic_workspace` has a `deletion_protection` argument, and it is `true` unless you change it. While it's on, the provider returns an error rather than destroy or replace the resource. The default also applies to a resource that you import and to one that an earlier provider build created, so an old workspace is protected even if its block never mentions the argument. Other types have it too, such as `anthropic_skill`, `anthropic_service_account` and `anthropic_federation_rule`. To check a particular type, look at its page on the Terraform Registry.